**Q: Checking something about the Windows Zoom Video SDK: `startVideo()` on the video helper affects only my camera, not other participants'. True?**

True. Helpers in this SDK control your own streams only, so `startVideo()` and `stopVideo()` on the video helper switch your camera on and off. The video-sdk skill of the partner-built Zoom plugin, in Anthropic's knowledge-work-plugins repository, lists using helpers for remote users among its common mistakes. For a remote participant, subscribe to their video through the canvas on their user object instead:

```cpp
sdk->getVideoHelper()->startVideo();  // Starts YOUR camera
sdk->getVideoHelper()->stopVideo();   // Stops YOUR camera

remoteUser->GetVideoCanvas()->subscribeWithView(hwnd, ...);
```